**Networking** is the part of a Claude Managed Agents environment that you edit when the environment blocks MCP servers. The Claude Console reports the block with a warning below the **Environment** field in the Create session dialog box. Click **Edit environment**, which opens a new browser tab, and add the host from the **Resolves to** line, such as `wiki.abcd1234.tunnel.anthropic.com`, to **Allowed hosts**. The recommendation is to leave **Allow MCP servers** unchecked. Click **Save**, then return to the tab with the dialog box. The host belongs to an MCP tunnel, in research preview on Claude Platform.